**Ever since we attached an MCP server to our agent, some Managed Agents sessions sit there waiting. Our Java approval code was fine before that. What did we miss?**

Probably a second branch. MCP tool calls arrive as their own event kind, so an approval check placed only under `isAgentToolUse()` never sees them. The loop has to look for the `ASK` evaluated permission on both kinds and confirm every paused call:

```java
var ask = Optional.of(BetaManagedAgentsAgentEvaluatedPermission.ASK);

if (event.isAgentToolUse()) {
    var call = event.asAgentToolUse();
    System.out.println("Tool: " + call.name());
    if (call.evaluatedPermission().equals(ask)) confirm.accept(call.id(), approve(event));
} else if (event.isAgentMcpToolUse()) {
    var call = event.asAgentMcpToolUse();
    if (call.evaluatedPermission().equals(ask)) confirm.accept(call.id(), approve(event));
}
```

Both helpers are your own code. `approve` returns the decision, and `confirm` is a `BiConsumer<String, Boolean>` that sends a `BetaManagedAgentsUserToolConfirmationEventParams` event with `Result.ALLOW` or `Result.DENY`.